Reading through her test logs, Yuki notices something repetitive: in every single run, the agent wrote its own small program to parse the same kind of sensor export before starting the real work. She is an engineer at a greenhouse company, testing packaged instructions for weekly climate reports.

For an Agent Skill, this pattern is a signal to bundle repeated work. If every test run independently wrote a similar helper script, such as a chart builder or a data parser, that script belongs in the skill's `scripts/` directory. Yuki should move a parser into `scripts/` so that it ships with the skill, then rerun her test cases. Bundling repeated work is also one of the guidelines to include when she asks an LLM to propose changes from her eval signals and current `SKILL.md`.